# Decision guide: one URL or several for a Claude Connectors Directory listing

The Connection step is the first thing the developer portal at claude.ai/directory/manage asks of an author who submits a remote MCP server to the Connectors Directory. The answer decides which label the listing needs before it can go live.

**All users connect to the same address.** Paste the server's `https://` URL, or choose a custom connector already added to Claude. After submission, Anthropic runs an automatic policy compliance scan and by default approves the server as a Community connector. Some submissions are also reviewed by a person. Once approved, the connector is listed by selecting **Publish** on its portal page.

**Users connect to different addresses.** Select **Users connect to different URLs**, then one of two options. Both share a publishing rule: the **Verified** label must be on the listing before it can be published, so the default Community approval isn't enough. Each option also removes a choice from the later Authentication step:

| Option | Label needed to publish | Unavailable in the Authentication step |
|---|---|---|
| **Multiple URLs** | **Verified** | A custom connection |
| **URL pattern** | **Verified** | Anthropic-held client credentials |

An author who wants Anthropic to hold the OAuth client ID and secret therefore can't do so with **URL pattern**.

**Timing.** The decision doesn't have to be rushed to meet a submission window, because the portal is always open for new submissions. An author can settle how customers will reach the server first and submit when that is clear. A launch plan for a server with per-customer URLs should place the **Verified** label ahead of the publication date.